Priya runs technology for a mid-sized asset manager. Her analysts want AI help with recurring jobs like pitch preparation and closing the books, but she doesn't want to design each agent from a blank page, and her firm has its own way of building models.

Anthropic has shipped ten pre-built agent reference architectures for financial services work. A reference architecture here is a template: it packages the skills, tools, and data connections that one specific workflow needs. Skills are reusable, encoded workflows that teach Claude to complete a task in a repeatable way.

The templates suit Priya's situation because they are meant to be adapted. A firm can customize each one to its own modeling standards, its data sources, and its review steps. She would pick the template that matches a workflow, such as Pitch builder or Month-end closer, and adjust those three things to fit her firm.